**Design note: how "AI Fluency for small businesses" was shaped**

Anthropic did not start from a blank page when it made the Claude Academy course "AI Fluency for small businesses." The course builds on Anthropic's "AI Fluency: Framework & Foundations" and reworks it for small companies. Three features of that setting create unique considerations for AI collaboration: resources are limited, the business has accountabilities to meet, and customer experience is at stake.

**Goal.** The course helps owners and staff develop practical AI collaboration skills through the 4D Framework, which stands for Delegation, Description, Discernment, and Diligence. Research, customer data, and operations are among the everyday tasks it works through, with attention to keeping the business faithful to its mission and values.

**Audience.** Staff across the business are addressed, whether they handle customer interactions, manage the back office, run supply chain operations, or lead the company. The material looks both at common individual tasks and at what it means to implement AI throughout a small business.

**Partners.** Anthropic created the course with PayPal, Prospect Butcher Company, and MAKS TIPM Rebuilders, drawing on research with small business professionals about their needs, concerns, and aspirations for AI adoption. The latter two partners are the small businesses that learners see throughout the course: a Brooklyn butcher shop and an automotive power-module rebuilder.

**Terms.** The course is copyright 2026 Anthropic and carries the CC BY-NC-SA 4.0 license.